**Q: Our users run Claude for Excel and Word through Amazon Bedrock instead of Claude accounts. Which settings send telemetry to our OpenTelemetry collector?**

That is a direct-provider deployment of Claude for M365, meaning one that authenticates against Amazon Bedrock, Google Cloud Vertex AI, Microsoft Foundry, or a gateway. It uses three configuration keys:

| Key | Format | Purpose |
| - | - | - |
| `otlp_endpoint` | HTTPS URL | Collector base URL; one trailing slash is stripped |
| `otlp_headers` | `key1=value1,key2=value2` | Optional authentication headers |
| `otlp_resource_attributes` | `key1=value1,key2=value2` | Optional attributes added to the resource of every span and log record |

The `claude-for-msft-365-install` setup plugin writes these keys for you, or you can set them by hand in the manifest URL or a bootstrap endpoint response.